**Capturing what happens inside a Zoom breakout room**

Anyone trying to record a breakout room discussion meets three limits. Being the host does not allow recording a breakout room the host is absent from. A local recording covers nothing but the room where the recorder is located. A cloud recording covers the main session alone. These are the recording limitations listed in the breakout rooms reference of the partner-built Zoom plugin in anthropics/knowledge-work-plugins.